# Design note: a shell helper that archives Claude API vault credentials

**Goal.** Operators need one command that archives a credential stored in a vault, using the Claude API's beta Archive a Credential endpoint on `api.anthropic.com`.

**Implementation.** The helper wraps the curl call and takes the vault identifier first and the credential identifier second.

```bash
archive_credential() {
  VAULT_ID="$1"
  CREDENTIAL_ID="$2"
  curl https://api.anthropic.com/v1/vaults/$VAULT_ID/credentials/$CREDENTIAL_ID/archive \
      -X POST \
      -H 'Content-Length: 0' \
      -H 'anthropic-version: 2026-10-21' \
      -H 'anthropic-beta: managed-agents-2026-04-01' \
      -H "Authorization: Bearer $ANTHROPIC_API_KEY"
}
```

The key is read from the `ANTHROPIC_API_KEY` environment variable and sent as a bearer token.

**Argument order.** Two positional arguments are easy to swap. In Anthropic's example response, the credential's `id` begins with `vcrd_` and its `vault_id` begins with `vlt_`, so the usage text shows `archive_credential vlt_… vcrd_…`. These prefixes come from example values, so the helper mentions them as a hint and does not reject other input.

**Output.** The helper prints the JSON response unchanged. An operator can expect an object like the example, whose top-level `type` is `"vault_credential"`. Its `auth` object shows `"type": "static_bearer"` and an `mcp_server_url`, the address of an MCP (Model Context Protocol) server, with the value `https://example-server.modelcontextprotocol.io/sse`.

**Out of scope.** The helper offers no option to display or save the credential's secret. The API never returns sensitive fields, so the response has no secret to extract, and the example's `auth` object contains only the type and the server URL.